Whether a Claude API request with thinking turned off succeeds on Claude Opus 5 or Haiku 5.5 depends on the effort level sent with it. Paired with `xhigh` or `max`, the two highest levels, the request fails with an error. A developer who wants either model to skip thinking, the reasoning step before a response, therefore has to keep effort at `high` or a lower level.